**Same image, many requests to Claude**

*Every call I make to the Claude API includes the same product photo, and re-encoding it each time feels wasteful. Is there something better?*

Use the Files API, which lets you upload a file and get back an identifier called a `file_id`. It is the right choice when an image gets used repeatedly or when you'd like to skip the encoding overhead. Upload your product photo a single time and keep the `file_id`. Later messages then include an `image` block with source type `file` that cites the ID, and you stop resending base64 data.

One platform caveat applies: Amazon Bedrock and Claude Models on Google Cloud (Google managed) support only base64 image sources, so `file_id` references aren't available on them.